**Could someone show me a curl call for listing a project's attachments with the Claude Compliance API? I'm not sure which headers it takes.**

The List project attachments endpoint lists two headers: `anthropic-version`, a string, and `x-api-key`, which is optional. This example call sends `anthropic-version` and puts the key in an `Authorization: Bearer` header:

```bash
curl https://api.anthropic.com/v1/compliance/apps/projects/$PROJECT_ID/attachments \
    -H 'anthropic-version: 2026-10-21' \
    -H "Authorization: Bearer $ANTHROPIC_COMPLIANCE_API_KEY"
```

Set `PROJECT_ID` to the project's ID, such as `claude_proj_abc123`, and `ANTHROPIC_COMPLIANCE_API_KEY` to your key. A 200 response contains `data`, `has_more` and `next_page`.